**Same `data_refreshed_at`, sums still differ. Next step?**

*Usage and Cost Analytics API, grouped by project. Blank rows included. Report and ungrouped total show identical timestamps.*

Look at paging. Confirm that your code read every page of the report. If it did, send both the grouped request and the ungrouped one again.

Resending can help because results can change while you move from one page to the next, and `data_refreshed_at` won't reveal that. Each later page of a report simply repeats the timestamp from the first page. A match between report and total therefore doesn't rule out a change in the middle of paging.

This applies to reports by project and project tag, a beta feature under the header `analytics-usage-cost-2026-08-24`.